A game developer's TypeScript Agent SDK agent starts an asset build in the background. Midway through, he notices the wrong branch is checked out, and his habit is to hunt down the process and kill it by hand.

The built-in `TaskStop` tool lets Claude end it. The tool stops a running background task or shell by ID, given in `task_id`.

```typescript
type TaskStopInput = {
  task_id?: string;
  shell_id?: string; // Deprecated: use task_id
};
```

`TaskStopInput` still contains `shell_id`, but that field is deprecated in favor of `task_id`, so any code of his that inspects these inputs should look at `task_id`.

The same field reaches further than builds. As of Claude Code v2.1.198, `task_id` also accepts an agent-team teammate or a named background agent, identified by either its agent ID or its name.